A graduate student has a climate report saved on her laptop and wants Claude to interpret its temperature graphs from a Python script. She has the file path but is unsure what form the file must take before it goes into a request.

For PDF support in the Claude API, she can send the file's contents as a base64 string, which is a text encoding of binary data. Preparing it takes three steps: open the file in binary mode (`"rb"`), encode the bytes with `base64.b64encode`, and decode the result to a UTF-8 string.

```python
import base64

with open("climate_report.pdf", "rb") as pdf_file:
    base64_string = base64.b64encode(pdf_file.read()).decode("utf-8")
```

The resulting `base64_string` becomes the `data` value of a `document` content block, whose `source` also has `"type": "base64"` and `"media_type": "application/pdf"`. She places that block in the user message next to a text block containing her question.